**How do I get an identity token into my Kubernetes pod for Claude API federation, and do I have to refresh the file myself?**

Use a `projected` volume with a `serviceAccountToken` source. For Workload Identity Federation (WIF), set its audience and lifetime to what your Anthropic federation rule expects, then mount the volume read-only:

```yaml
spec:
  serviceAccountName: inference-worker
  volumes:
    - name: anthropic-token
      projected:
        sources:
          - serviceAccountToken:
              audience: https://api.anthropic.com
              expirationSeconds: 600
              path: token
  containers:
    - name: app
      image: your-registry/inference-worker:latest
      volumeMounts:
        - name: anthropic-token
          mountPath: /var/run/secrets/anthropic.com
          readOnly: true
```

The JWT lands at `/var/run/secrets/anthropic.com/token`. No refresh job is needed on your side: the projection writes a fresh token to the mount path and rotates it before `expirationSeconds` (600 seconds here) runs out. With this spec the token's audience claim is `aud: ["https://api.anthropic.com"]`.